Debugging a misplaced click is easier with some view of why the model chose that spot. That view is missing unless requested, because Claude Opus 5.5, Claude Sonnet 5 and the other models supporting the computer use toolset (`computer_toolset_20260801`, for desktop control) leave thinking text out by default. To get a summary of the reasoning and look for potential issues such as coordinate errors, add this to the thinking configuration:

```
display: "summarized"
```